**Q: My teammate's test conversations jump directly to the fallback model on later turns. Mine never do, with identical prompts. What could differ?**

That jump is sticky routing, a part of the Claude API's server-side fallback beta, and three kinds of requests go without it.

Requests under zero data retention (ZDR) and requests with customer-managed encryption keys have none, because sticky routing depends on a stored record and nothing is recorded for them. Requests that continue a message thread are the third kind: they never start sticky routing and never use it.

If none of those describes your setup, confirm that your later requests set `fallbacks`, name the same model, and begin with the same `system`, `tools` and messages. The routing is best effort in any case.